**Walking through every user profile**

Retrieving a full list of user profiles from the Claude API can take several requests. Begin by calling `GET /v1/user_profiles` with no cursor, which returns the first page. Read the `next_page` string in the response, for example `"page_MjAyNS0wNS0xNFQwMDowMDowMFo="`, and send it back to fetch the following page. The query parameter that receives this cursor on List User Profiles is `page`. Stop once a response shows `"next_page": null`, which signals the end of the results.